On Monday, Claude in Slack behaved differently toward a video-lesson host used by a language-tutoring marketplace. The log shows that somebody edited the website rule on Friday, but the record has no old value beside the new one.

The record is a Claude Tag `ccr_agent_proxy_rule_updated` event in the Activity Feed, and it describes the domain entry only as it stands after the edit. To reconstruct the edit, take the event's `rule_id`, find the previous `ccr_agent_proxy_rule_created` or `ccr_agent_proxy_rule_updated` event with that same `rule_id`, and compare fields such as `hosts`, `ports`, `methods` and `action`.

The earlier event exists only if the Compliance API was on at the time. If every field matches, the edit may have been to the text of a path pattern or prefix, which comparison doesn't reveal. Reading the domain entry gives the current text. The Claude Tag API is a beta for Claude Enterprise organizations.